PCI DSS is the last of the five frameworks in the table of common frameworks in the compliance-tracking skill, part of Anthropic's Operations plugin in the GitHub repository anthropics/knowledge-work-plugins. The skill describes its focus as payment card data and gives three key requirements for it: encryption, access control and vulnerability management.